`event.Delta.Text` and `anthropic.TextDelta` are the two routes to streamed text in the Claude API Go SDK, one for each streaming style. The loop over the beta streaming tool runner reads the first directly, and the value is empty for events that aren't text deltas:

```go
fmt.Print(event.Delta.Text)
```

The plain `client.Messages.NewStreaming` loop reaches the second through nested type switches:

```go
switch eventVariant := event.AsAny().(type) {
case anthropic.ContentBlockDeltaEvent:
    switch deltaVariant := eventVariant.Delta.AsAny().(type) {
    case anthropic.TextDelta:
        fmt.Print(deltaVariant.Text)
    }
}
```